**The Files API as the download path for Agent Skill documents**

The Files API is how a developer retrieves documents that Agent Skills produce through the Claude Messages API. Agent Skills are folders of instructions, scripts and resources that run through the code execution tool. When a Skill makes an Excel, PowerPoint, PDF or Word document, the Messages response reports a `file_id` attribute for it. Downloading the real content is a separate step, and it must go through the Files API using that `file_id`.